**`registering certificate` and the status that follows it**

`registering certificate` is the text to look for in a failed setup log of a Claude Enterprise MCP tunnel, since a status after it, such as 401, decides the fix. The failure itself is logged as `init failed` along with its cause. On Helm, read the log with:

```bash
kubectl -n mcp-tunnel logs job/mcp-tunnel-setup
```

Docker Compose logs use the Helm chart's names. `tunnel.id` is `TUNNEL_ID` and `tunnel.domain` is `TUNNEL_DOMAIN` in `.env`, and each key of the `mcp-tunnel` Secret is a file in `data/`.